It is Friday evening, the IT administrator has gone home, and Lucía, a project manager at a construction firm, must answer a difficult client email tonight. The Claude setup screen in Outlook says that her administrator has to act first.

Claude for Outlook does not make her wait. Lucía selects "Continue without mailbox access" and uses Claude on the email she has open. The features that look beyond that email, such as triage, search, and free/busy lookups, stay off until the administrator acts.

Continuing does not lose the admin request. At the message box, in the row with the + button, there is a warning button. Selecting it offers the same link or request for her Microsoft 365 administrator that the setup screen offered, along with Retry, which she selects after the administrator has approved access or assigned her.